**`client.beta.files.list()` pagination in Python SDK 1.2.0**

`client.beta.files.list()` began returning `SyncPageCursor[BetaFileMetadata]` or `AsyncPageCursor[BetaFileMetadata]` in version 1.2.0 (2026-08-27) of the Anthropic Python SDK. These results have `data` and `next_page`, and the method paginates with `page=` and `ids=`. It previously returned `SyncPage` or `AsyncPage`, with `data`, `has_more`, `first_id` and `last_id`, and took `before_id=` and `after_id=`. Iterating the result for auto-pagination was unchanged.

```python
result = client.beta.files.list()
result.data
result.next_page
```